**Signature checks after a secret is replaced**

A receiver still holding the previous signing secret cannot verify what Anthropic delivers once that secret has been replaced. There is no overlap period in organization webhooks (beta, Claude API): the former value is invalid immediately, and even retried deliveries of older events carry signatures made with the new one. Be ready to load the new secret from the response into your receiver without delay. The request that performs the swap is `POST /v1/organizations/webhooks/{webhook_endpoint_id}/regenerate_signing_secret`.